A research librarian is skeptical of automated literature tools because many seem to treat every paper alike. She wants to know whether a model can keep in mind how often a paper is cited and how good its journal is while reading the science itself.

FutureHouse, a nonprofit building AI agents for scientists, reported that Claude 3.7 did this in its system. "Claude 3.7 is an excellent model for orchestration," said FutureHouse's Skarlinski in Anthropic's case study. Skarlinski pointed to how the model processed complex scientific literature while staying aware of metadata, meaning information about a paper such as citation counts and journal quality. According to Skarlinski, this contextual reasoning "significantly improves our final outputs" compared to other approaches. Contextual understanding was the second of the three capabilities for which FutureHouse selected Claude.